**Q: I run a small marketing team, and I keep assuming Claude's partner catalog is mostly for engineers. Did anything get added for people like us?**

It did. On November 4, 2026, Anthropic announced new listings in Claude Marketplace for marketing and creative work, and the ones it named were AirOps, Runway, and Webflow. Claude Marketplace is where teams find partner tools and services to get more from Claude. The marketing and creative listings were announced in the Claude changelog along with additions for security, development infrastructure, and productivity, so the update reached beyond engineering. Counting these additions, the Marketplace had over 25 partner agents and products at the time of the announcement.